Live simultaneous interpretation in both directions, available for the whole event, accompanied a program in which most sessions were in English and some were in Japanese. The agenda marked the Japanese-language talks, such as "The last mile is the spec". English was the language of office hours. These were the language arrangements at Code w/ Claude 2026 Tokyo.